A migration rulebook and a per-site gap inventory can disagree: the rules might mistranslate a row, or a rule might go unexercised by any row. Anthropic's Claude Code Migration Kit has adversarial agents hunt for these after the inventory is fully populated, accepting "no contradiction without an example," so rule, row and faulty translation must all be identified. Claude fixes confirmed problems in the inventory but only queues rulebook edits for the human. The kit names this check the joint audit.